**The removed trio: `temperature`, `top_p`, `top_k`**

`top_k`, `top_p` and `temperature` are request parameters that Claude API version `2026-10-21` no longer has. Sending any one of them under that version produces a 400 error. To repair such a request, delete each of these names from it:

```text
temperature
top_p
top_k
```

Resetting one to its default value is not the remedy, since the version removed the parameters themselves. Whatever behavior the setting was meant to encourage should be requested through prompting, meaning instructions written into the prompt that Claude reads.